**Why a scheduled Managed Agents run may not start exactly on the cron time**

Nine minutes is the upper bound and five seconds the lower bound on the timing spread for scheduled runs in Claude Managed Agents. Within those bounds, the spread is up to 15% of the gap between one run and the next. The platform shifts firing times this way to spread load, and the behavior is called jitter. It applies to scheduled deployments, the objects that start sessions on a cron schedule.